**Claude Desktop says "Blocked by policy" when I try to SSH into our build server. I figured I just need to fix my SSH config. Which setting is it?**

This one goes to your organization's administrator. When Claude Desktop shows `Blocked by policy`, or any message about your organization's settings, during an SSH session, send the administrator that message along with a link to the "SSH for administrators" guide.

Check also how your organization runs Desktop. If it runs on a third-party provider, such as Amazon Bedrock, some causes of SSH failures and some of the steps to fix them differ. A separate third-party SSH guide covers those differences, so read it in addition to the regular troubleshooting steps.